**Q: We set `inference.gateway.streaming` to `false` in self-hosted Claude Managed Agents, and I lifted the read timeout on our model gateway to 5 minutes, since that's the default I remembered. Long replies keep failing. What did I miss?**

You matched the wrong limit. Five minutes is the default of `limits.stream_idle_timeout`, which comes into play when replies stream. With streaming off, the limit to match is `limits.model_call_timeout`, and its default is 20 minutes.

Raise the model gateway's read timeout to that value, and do the same for the gateway's proxies, because their read timeouts have to match as well. If your server sets `limits.model_call_timeout` to something other than the default, use your configured value for all of them.